Someone who keeps real estate deals in TurboOffice and wants to handle them from Claude can add a plugin built for that purpose. It covers five areas of deal work: offers, contracts, documents, tasks and whatever a given deal is still missing. The link to the service is a bundled connector to turbooffice.ai. In the Claude marketplace, this plugin is listed under the name Turbooffice.